**The Resource data type in MCP**

A resource definition in the Model Context Protocol (MCP), specification version 2026-07-28, describes one piece of data that a server shares with clients. It includes `uri`, the unique identifier, and `name`. Six more fields are optional: `title` (a human-readable name for display), `description`, `icons` (an array for display in user interfaces), `mimeType`, `annotations`, and `size` (in bytes).

```json
{
  "uri": "file:///project/src/main.rs",
  "name": "main.rs",
  "title": "Rust Software Application Main File",
  "description": "Primary application entry point",
  "mimeType": "text/x-rust"
}
```